**Questions about Claude-made Android widgets that have a scheduled task**

When a home screen widget made with Claude for Android needs content such as a morning digest, Claude sets up a scheduled task in the chat. Each run of the task counts toward usage limits. These widgets are in beta on the Pro, Max, and Ultra plans.

*I dragged the widget to Remove. Is the digest still running?*
Yes. Remove takes the widget off the home screen and does nothing else: the widget isn't deleted and its task isn't stopped. To stop the task, delete it under Scheduled.

*I deleted the widget's artifact without using "Delete widget." Is anything left?*
The task may be. "Delete widget," in the menu at the top of the widget's page, usually removes the task for you. If you deleted the artifact somewhere else, delete the task under Scheduled yourself.

*The widget reads "This widget isn't available for this account." What does that mean?*
Widgets aren't included in your plan. For a widget with a scheduled task, the step to take is deleting that task under Scheduled.

*Will switching accounts affect what I typed into the widget?*
It will. For a widget that uses a scheduled task or a connected app (a connector), moving to another account or organization erases the counts, lists, and other entries saved on the device.

*Does signing out or uninstalling stop the task?*
No. The task keeps running after either one.